**Annotated code: one scale factor, used in both directions (Python)**

This Python code for Claude's computer use tool sizes screenshots to the limits of models earlier than Claude Opus 4.7: 1,568 pixels on the long edge and approximately 1.15 megapixels in total. `capture_and_resize` and `perform_click` stand for your own functions.

```python
import math

screen_width, screen_height = 1920, 1080


def get_scale_factor(width, height):
    long_edge_scale = 1568 / max(width, height)
    total_pixels_scale = math.sqrt(1_150_000 / (width * height))
    return min(1.0, long_edge_scale, total_pixels_scale)


scale = get_scale_factor(screen_width, screen_height)
screenshot = capture_and_resize(
    int(screen_width * scale), int(screen_height * scale)
)


def execute_click(x, y):
    perform_click(x / scale, y / scale)
```

**The three candidates.** `long_edge_scale` enforces the edge limit, and here it is about 0.817. `total_pixels_scale` enforces the area limit; it takes a square root because the factor applies to both width and height, and it comes to about 0.745. The constant `1.0` leaves a screen that already fits at its original size. The smallest value wins, so the image becomes 1429x804.

**The division.** Claude's coordinates refer to pixels in the full-display screenshot that it received, not to the physical screen. A click requested at (700, 400) maps to roughly (940, 537) on the 1920x1080 display. This is the reason `scale` is stored after the capture instead of being discarded.

**What stays in your code.** The `computer_toolset_20260801` toolset takes no display dimensions, so resizing on the way out and rescaling on the way back are all that an application needs. Models that support that toolset are in the high-resolution tier, however, and should be sized to their 4,784 visual-token limit instead of using the two constants above.